"Which hour was busiest?" and "what happened hour by hour?" take different requests to the beta Usage and Cost Analytics API on Claude Platform. For the first, bucketing is enough, because rows are ranked by the `order_by` metric over the full range, with the biggest on top and `order=asc` flipping that. For the second, buckets must arrive in sequence, newest first (oldest first under `order=asc`) and largest first inside each bucket. That sequence needs `order_by=time` as well.

```text
time_bucket_width=1h&order_by=requests
time_bucket_width=1h&order_by=time
```